**Oversized desktop images are rejected, not shrunk**

The API refuses any image beyond the model's image limits, and the Anthropic TypeScript SDK does no resizing on the way there. Sizing therefore belongs to your driver, the `BetaAbstractComputerToolset20260801` subclass that serves the beta computer toolset. One tool has a further rule about where its pixels come from: a region should be grabbed at the display's resolution, and not cut out of the already scaled screenshot, when implementing `zoom`.